Filling in a "new application" form for a planetarium's show-scheduling agents, an administrator reaches the ID box and is about to paste in the agent platform's issuer URL.

That value isn't allowed. The agents run in self-hosted Claude Managed Agents, whose deployment trades workload authorization grants (signed JWTs) for access tokens. A client is registered only if the authorization server requires one. When it does, the settings are:

- **ID:** anything other than the deployment's issuer URL.
- **Authentication:** `private_key_jwt`, under the deployment's key set.
- **Grant types:** the JWT bearer grant type only.

The client assertion, the JWT that authenticates the client, has the authorization server's issuer URL as its `aud` and an `exp` that is 150 seconds after its `iat`. The server accepts each `jti` once. When the key set is pasted, the client's copy is replaced at once with each whole new set.